Trimming a follow-up request on a message thread (beta, the Messages API's short-lived stored conversation) does not mean stripping it to bare messages. The system prompt is dropped, because a continue request that sends `system` gets a 400. Settings that were fixed when the thread was created are sent again unchanged. In the hand-written Python pattern, those repeated fixed fields are `model`, `max_tokens` and the top-level `cache_control`.

```python
reply = client.beta.messages.create(
    model="claude-opus-5-6",              # same as on create
    max_tokens=16000,                     # same as on create
    cache_control={"type": "ephemeral"},  # same as on create
    messages=new_messages,                # no system here
    thread={"type": "continue", "previous_message_id": previous_id},
    betas=["message-threads-2026-08-12"],
)
```